The term Covered Models names a group of Claude models that Anthropic places outside the general coverage of legacy zero data retention (Legacy ZDR). Using one of them carries a 30-day data retention requirement, unless your organization qualifies to use it with zero data retention. The models in the group are not all governed by one blanket statement: each has its own Legacy ZDR rule, given in Anthropic's model-specific data retention requirements.